**After my tool finishes, do I send only the result in the next request?**

*I figured the follow-up could be just the output, with no history and no tool definitions.*

The follow-up needs more than that. When a Claude API response for a client tool (one your code runs) stops with `stop_reason` of `tool_use`, run each tool that a `tool_use` block names, passing its `input`. Then build a new request with four ingredients:

1. The earlier messages, kept in place.
2. The response's `content`, unchanged, as an `assistant` message.
3. A `user` message holding the `tool_result` blocks, one per `tool_use` block.
4. The same `tools` as the first request.

Claude uses the results to continue its response. Should that next response also stop with `tool_use`, go through the whole cycle again.